To refresh its setup automatically, a furniture-rental startup added `replace_triggered_by` to an `anthropic_skill` that its support agent relies on. The developer is about to approve the run because the plan shows no errors.

That plan isn't enough evidence. Terraform doesn't tell the Anthropic Terraform provider when a replacement is forced through `replace_triggered_by`, the `-replace` option or a tainted resource. The skill has `deletion_protection`, the argument that blocks destroying or replacing a resource and defaults to `true`. While it is on, the apply fails even after an error-free plan. The failure can also leave damage: before the apply stops, it can destroy resources that depend on the protected one.

The safe order is to turn `deletion_protection` off in an earlier apply and force the replacement afterward. Replacing a skill deletes all of its versions.